A drone frame designer is ranking candidate arms by weight, lightest first. For one candidate, the CAD model could not work out a mass. He wonders whether a zero should fill the gap.

The design-space-explore skill in Anthropic's Claude for Manufacturing plugin says it should not. The skill builds a variant manifest, with one row per CAD variant, and each row's `properties` field holds whatever the model could compute. A value that the model couldn't compute is left absent and is never set to zero.

The reason shows up directly in his ranking. A variant recorded as `mass: 0` reads as massless and would win a lower-is-better weight criterion outright. That is the wrong outcome for a variant nobody could actually measure, so the unmeasured arm simply carries no mass value in its row.